**Q: I'm guessing that a client who receives an Opus Growth report has to sign up for something before reading it. True?**

No. The Claude marketplace listing for the Opus Growth plugin says that the reader needs no account. The report arrives as a single PDF that combines three kinds of data: ads data, GA4 (Google Analytics 4) data and Search Console data. On the requesting side, the listing says that Opus Growth writes the report from one sentence, so a one-sentence request from the user is enough to produce the document, which the client can then read without signing up.